The settings screen of a furniture-assembly helpline has a model dropdown copied from a colleague's Claude API project, with Fable and Mythos entries at the top. The helpline itself runs on Microsoft Foundry hosted on Azure, and it needs long troubleshooting chats summarized without the recent reasoning being rejected.

What it needs is compaction and preserved thinking: the Messages API writes a compaction block that stands in for older messages, and thinking blocks in the turns after it can stay valid. The feature is in beta and requires the `compact-2026-09-04` header. On Azure-hosted Foundry, no Claude Fable model and no Claude Mythos model is listed for it. The dropdown should offer the four supported choices: Claude Opus 5.5, Claude Sonnet 5.6, Claude Sonnet 5.5 and Claude Haiku 5.5.